Vercel Connect mints tokens for an app, and Vercel's Claude Marketplace listing describes them as short-lived and scoped. Each token maps back to a user's permissions. The stated result, in the listing's words, is that "a user never accesses systems and data they shouldn’t." Vercel Connect is listed among the tools for governing and securing apps created with Claude.